# Worked Example: How the Productivity Plugin's `update` Skill Maintains Memory

The productivity plugin in Anthropic's anthropics/knowledge-work-plugins repository keeps memory files about a user's people, projects and terminology. Its `update` skill tells Claude to test that memory against the task list by trying to decode every entity in each task: people, projects, acronyms, tools and links. The skill's own example looks like this:

```
Task: "Send PSR to Todd re: Phoenix blockers"

Decode:
- PSR → ✓ Pipeline Status Report (in glossary)
- Todd → ✓ Todd Martinez (in people/)
- Phoenix → ? Not in memory
```

Two entities resolve and one does not, and Claude is to track what is fully decoded and what has gaps. Unknown terms are then grouped and put to the user as questions, such as "What's Phoenix?" or, from the task "sync with Maya on API design", "Who is Maya?" Answers go into the appropriate memory file: people/, projects/ or glossary.md.

Enrichment comes next, because tasks often contain richer context than memory. A link in a task is added to a project or people file. A status change like "launch done" updates the project's status and demotes the item from CLAUDE.md. A relationship like "Todd's sign-off on Maya's proposal" becomes a cross-reference between people. A deadline is added to the project file.

Running with `--comprehensive` adds suggestions drawn from recent activity. The skill's sample output lists Maya Rodriguez (12 mentions; design, UI reviews) as a new person, Starlight (15 mentions; planning docs, product) as a new project or topic, and a cleanup question about the Horizon project: "No mentions in 30 days. Mark completed?" These suggestions are sorted by confidence, with high-confidence ones offered to add directly and low-confidence ones asked about.